Timing is the dividing line between the two ways Claude Platform summarizes older context. An application content to name a token count and let the API act when input reaches it wants threshold compaction, which is in beta. An application that prefers to pick the moment of the summary itself wants on-demand compaction. Neither displaces the other, as the platform supports them side by side.